**Q: I've written three paragraphs in my Agent Skill describing the tone and depth I want. Would samples do better, or is that only a prompting trick?**

Samples belong in Skills too. The approach is called the examples pattern: you put input/output pairs in the Skill, the same way you would in regular prompting. Each pair shows an input and the output you want for it. The pattern fits any Skill whose output quality depends on Claude seeing examples. Compared with descriptions alone, examples communicate the intended style and level of detail more clearly, so adding pairs addresses exactly the two things your paragraphs are trying to describe.